If words appear only as pixels, for instance in a screenshot someone took of a document, a Claude Enterprise organization's AI security server has no way to evaluate them when it rules on the prompt. It may be given extracted text and metadata for an attachment, never the underlying file or image bytes. Even for a regular document, parts that Claude doesn't read as text might be missing from the transcript. These limits come from the prompt frames used by Inference hooks prompt checks.